**Annotated terminal session: three searches, run twice**

The commands below scan a repository whose code runs in a `limited` cloud sandbox of Claude Managed Agents, a beta feature (header `managed-agents-2026-04-01`). The Claude API rejects some calls that come from these sandboxes. Until December 14, 2026, it lets through many of the calls listed as failing, so the affected calls should be moved before that date.

```bash
# API keys and Claude Code routine tokens
grep -rnE 'ANTHROPIC_API_KEY|sk-ant-|claude_code/routines' .

# Claude API access tokens
grep -rnE 'ANTHROPIC_AUTH_TOKEN|ANTHROPIC_PROFILE|fdrl_' .

# Self-hosted worker credentials
grep -rnE 'ANTHROPIC_ENVIRONMENT_KEY|ANTHROPIC_WORK_SECRET' .
```

**Run all three.** Stopping after the first command leaves gaps, because credentials other than API keys can fail on the restricted calls too.

**Look beyond the repository.** Apply the same strings to the files, agent prompts and deployments that sessions use. Then open the vault credentials and look for API keys from any Claude organization.

**Leave routine tokens untested.** A hit on `claude_code/routines` may lead to a token that the code sends to a `/v1/claude_code/routines/` URL. That is a Claude Code routine token, and a valid request with it starts a run. If the routine belongs to an organization other than the one running the session, the call that triggers it has to leave the sandbox. Putting that organization on the trusted organizations list doesn't help, since a routine token from a trusted organization is still treated as another organization's key.

**Run the searches again at the end.** Once the calls are relocated, delete every API key owned by another organization from the places searched earlier, vault credentials included. The repeat search should show that no sandbox code makes a call from the list of calls to move and that no such key is left.